**Bundles combine: one write grant is enough**

Bundles in Claude Tag can each grant access to the same repository, and a session can write to it if any of its Bundles grants write access. A read-only grant in another Bundle doesn't reduce that. Removing the repository from one Bundle through the Claude Tag API (beta, Claude Enterprise organizations only) leaves write access from the others in place. The others include Bundles that Claude Tag manages, such as a channel's own Bundle.